``Couldn't run `<command>` for <name>`` is how Claude Code begins a refusal to run a shell command from a skill that injects dynamic context. The refusal comes from the permission checks on injected commands. One of two explanations follows: `This folder or one above it looks like a bare git repository that may not be yours`, or `A file named HEAD or .git in this folder or one above it may not be yours`.